**Why Claude Code guards folders containing mod code**

Changing a file in a directory that Claude Code loads mod code from causes it to reload and run that code. For this reason a directory passed with `--plugin-dir` counts as a protected path: writes are prompted in `default` and `acceptEdits`, routed to the classifier in `auto`, and denied in `dontAsk`. The mods Claude writes for the user get the same handling in the folder where it saves them, `~/.claude/dev-mods/`, or `dev-mods/` under the directory set by `CLAUDE_CONFIG_DIR`.